The Playground plugin's data-explorer template gives a separate rendering instruction for pipeline-style playgrounds in Claude Code. Its preview guidance otherwise describes syntax-highlighted output built with `<span>` tags, but for a pipeline it says to render a flow diagram. The diagram may run horizontally or vertically, and it is built from positioned divs with arrow connectors. A playground is a self-contained HTML file with controls, a live preview and a prompt to copy.